After every outage, Eilidh, a technical program manager, collects the promised fixes and chases them until they are finished. She also keeps needing to look up entries in her company's reference records while she does it. She wants to know whether she could handle both from Claude.

The incident.io connector for Claude lists four follow-up tools on its Claude marketplace page:

```
follow_up_create
follow_up_list
follow_up_stats
follow_up_update
```

It also lists three catalog tools:

```
catalog_entry_list
catalog_entry_show
catalog_type_list
```

According to the listing, the connector lets users track follow-ups, meaning the tasks left after an incident, and browse their incident.io catalog without switching tools. Eilidh's chasing falls under the four follow_up tools, and her lookups fall under the three catalog tools. The connector is installed through the listing's "Add to Claude" option.